# Reply to a developer who wants to skip the bucket on Bedrock

> We're adopting Enterprise Frontier Safeguards (EFS) on Amazon Bedrock, starting with Claude Opus 5.6. Someone told me no S3 bucket is required. Can I drop that task?

Possibly for that one model, but only after a check, and the check belongs ahead of any setup work.

Start by reading how data retention works for Claude Opus 5.6 on Bedrock. The answer changes your task list: if AWS confirms that zero data retention is on for Claude Opus 5.6, you don't need a bucket for that model. The condition is confirmation from AWS. A colleague's recollection doesn't meet it.

Keep the exception narrow. It concerns Claude Opus 5.6, and you shouldn't assume it carries over to any other model. If you add a second model later, ask AWS before you run it without a bucket.

The general rule explains why this matters. EFS on Bedrock is live only once your own Amazon S3 bucket is connected. Seeing `enabled` in Bedrock doesn't prove that step has happened. Until the bucket is in place, copies of your prompts and responses sit in AWS-managed storage, and that setup is not EFS.

Send your retention questions to AWS for a further reason. EFS on Bedrock is in beta, and during the beta some controls and data retention there can differ from what Anthropic's EFS guide describes. AWS supplies the details on those differences.

So keep the bucket task open for now. Remove it for Claude Opus 5.6 when AWS's confirmation arrives, and leave it in the plan for every other model until AWS has answered for each.